An API key that a user supplies to a plugin while working in **Code** in Claude Desktop on third-party (3P) may end up in an unencrypted file. That is the case on Linux, by default on Windows, and on a Mac whose login keychain refuses to accept it; otherwise macOS keeps it in the login keychain. The location is Claude Code's own credential store, which receives the values plugins flag as sensitive, known as secret plugin settings.